A tutor has a problem about two intersecting circles and cannot find the elegant argument before her lesson begins. She would settle for any method that finishes.

The solver heuristics file in Anthropic's math-olympiad plugin, solver_heuristics.md, calls that method coordinate bash and describes it as "Ugly but reliable." The solver places the configuration in coordinates chosen to kill degrees of freedom, with the origin at a center and an axis along a line, then computes everything explicitly. The algebra is heavy but mechanical.

Her case is worked in the file. For two circles with centers M and N and radii r and R, set M=(0,0) and N=(d,0). The intersection points then have x-coordinate (r²+d²−R²)/2d, and the file says everything follows from there.